**log-leave intake questions**

The log-leave skill in Anthropic's employment-legal plugin tells Claude to ask all of its intake questions in a single prompt: "do not drip them one at a time." The questions cover:

- Employee name or role (anonymized is fine)
- The state where they work, which determines which rules apply
- Leave type
- Leave start date
- Whether the leave is intermittent
- Expected return date, left blank if not known
- Whether the designation notice has been sent, and if so when
- Whether medical certification has been requested, and if so when